A support-tools developer wrote a filter that stops Claude's calls to a staging server and replies with a detailed explanation. Reading a session's transcript later, she finds both her explanation and the command Claude used, staging URL included.

Her filter is a request hook, installed on the machine of Claude Tag's self-hosted Agent Proxy (public beta), the proxy her company runs for sessions in a self-hosted environment. It worked as designed: a request the hook blocks or answers itself isn't sent to Anthropic. What the hook returns goes to the session, though, and can appear in the session's transcript, which reaches Anthropic. What Claude writes in the session, such as the command that made the request, still reaches Anthropic as well. She can shorten the hook's reply to keep detail out of the transcript, but blocking the request doesn't hold back Claude's command.